Zapia is an AI assistant launched by BrainLogic, a startup that builds GenAI-first products (products designed around generative AI) for Latin Americans. It works inside messaging apps like WhatsApp, where it holds natural, localized conversations with Latin American consumers. In those chats Zapia helps people discover products, get recommendations, make purchases and receive support, with the experience tailored to each user's country and region. Anthropic's customer case study describes Zapia as running on Claude through Google Cloud.